Reading a Zoom account's settings uses a scope ending in `account`, such as `account:read:settings:account`. Acting across the whole account uses one ending in `admin`, such as `meeting:write:meeting:admin`. Touching only the user's own data uses one ending in `user`, such as `meeting:read:meeting:user`. These endings are the access levels of Zoom's Granular OAuth scopes, as set out by the OAuth skill of the Zoom plugin in Anthropic's knowledge-work-plugins repository.